`BatchCreateParams.Request` represents one entry in a Claude Message Batches API batch in the Anthropic Java SDK. It is built with a `.customId(...)` and a `.params(...)`, then passed to `.addRequest(...)` on the `BatchCreateParams` builder.

```java
BatchCreateParams.builder()
    .addRequest(BatchCreateParams.Request.builder()
        .customId("request-1")
        .params(BatchCreateParams.Request.Params.builder()
            .model("claude-opus-5-6")
            .maxTokens(16000L)
            .addUserMessage("Summarize climate change impacts")
            .build())
        .build())
    .build();
```

The custom ID, here `"request-1"`, is what later ties a result to this entry. Results come back in any order, so position must never serve as the link.